**Q: I just spent a long chat walking Claude through my whole process, corrections and all. If I now ask it to turn that into a workflow, I'm assuming it can reuse what we did instead of quizzing me again. Is that right?**

That is how the `build-agent` skill in Anthropic's Small Business plugin is written. It calls a task the owner has just walked through in the conversation the best starting point. The transcript then serves as the specification, and the skill tells Claude to extract it rather than re-interview the owner. It also treats your corrections as the most valuable part of that transcript, because they encode judgment you would never have thought to state.